**When Conditional Access blocks a managed connector in Claude Desktop**

A Conditional Access policy that requires a managed device could block the sign-in of a managed MCP connector in Claude Desktop. Release v1.25927.0, dated 2026-08-04, addressed this on Windows and macOS by letting the connector authenticate through the Microsoft Entra account broker of the operating system. Where a device has no broker, sign-in continues in the browser. The subfield that provides this option is `managedMcpServers[].oauth.authFlow`.